"This widget isn't available for this account" is the message a Claude-made iOS Home Screen widget shows after a change to a plan without widgets. It appears the next time the Claude app is opened. Widgets are in beta on Pro, Max, and Ultra. What happens to the widget's scheduled task depends on the new plan. If that plan has no scheduled tasks, the task is saved but won't run. If the plan does have them, delete the task under Scheduled.